Once an invention disclosure has been screened, the user picks one of five paths and Claude offers to draft the matching document. A prior-art search gets a request listing claim concepts, inventors, technology classification and known references. Missing facts get follow-up questions for the inventor. A § 101 or patent-vs-trade-secret judgment gets a transmittal to outside counsel. A decline gets the standard inventor thank-you, and the disclosure is archived with the declination reason. A trade-secret route gets a note to the owner of trade-secret classification. The choices appear in the memo of the invention-intake skill, part of Anthropic's claude-for-legal ip-legal plugin.